**Thirteen skills and two redirects**

Thirteen skills cover a law school clinic's work from setup to offboarding. Setup and onboarding fall to cold-start-interview, build-guide and ramp. Casework uses client-intake, draft, memo, research-start, status and client-letter. Review, tracking and handover rely on supervisor-review-queue, deadlines, client-comms-log and semester-handoff. Anyone looking for the deprecated `plain-language-letters` is sent to `/client-letter` and `/status client`, while `/draft` takes over from the deprecated `form-generation`. Together these make up the skill set of Anthropic's Claude for Law School Clinics plugin.